When Claude records why an AI system holds a given role or risk tier under the EU AI Act, the reasoning carries a tag such as `[verify against current AI Act text]`. Removing those tags from outputs is forbidden, on the stated ground that they "are not hedging — they are the point." The rule, headed "`[verify]` tags stay," is one of the guardrails of the `/ai-inventory` skill in the ai-governance-legal plugin of Anthropic's claude-for-legal GitHub repository.